**Refusal of a value in `settings`: what is kept**

A refused value affects the whole `settings` object in the Claude Tag API (beta, Claude Enterprise only). If the API rejects any one value, it stores none of the settings in that request, including the valid ones. Channel setup is treated separately: when the request was Set Up Slack Channel and it set up the channel, the channel stays set up.